At a marketing agency, an operations engineer is automating the last-day checklist. The HR system supplies only an email address, and the departing person's access to Claude Enterprise has to end.

The Admin API handles this with a lookup and a removal. First find the member, here with the Python SDK and a key holding `read:members`:

```python
client = anthropic.Anthropic()

users = client.organization.users.list(email="departing@example.com")

for user in users:
    print(f"{user.id}: {user.email} ({user.role})")
```

Next, send `DELETE /v1/organizations/users/{user_id}` with the returned `id`, which needs `write:members`. If the member had a seat, it goes back to the pool. Members with administrative roles cannot be removed through the API.

An empty lookup also needs handling. Someone who was invited but never joined is not a member, so the script should list invites and withdraw that person's `pending` invite instead.